# Troubleshooting MCP argument completion

These entries concern `completion/complete`, the Model Context Protocol (MCP) request through which a client obtains autocompletion suggestions for prompt and resource template arguments. They apply to specification version 2026-07-28, under which servers SHOULD report common failures as standard JSON-RPC errors.

**Error `-32601`, method not found.** This is the code for an unsupported capability. If you maintain the server and it is meant to offer suggestions, confirm that it declares `{"capabilities": {"completions": {}}}`, which every server supporting completions MUST do.

**Error `-32602`, Invalid params.** Two failure cases share this code: the prompt name is invalid, or required arguments are missing. Compare the `name` in a `ref/prompt` reference with the prompt's actual name, then check the request for omitted arguments.

**Error `-32603`, Internal error.** Servers use this code for internal errors.

**A request copied from a short example.** Brief examples often show only `ref` and `argument` in the params. Every request, `completion/complete` included, MUST carry the required `_meta` fields. The metadata in question is `io.modelcontextprotocol/protocolVersion`, `io.modelcontextprotocol/clientInfo` and `io.modelcontextprotocol/clientCapabilities`.

**The list never grows past 100 entries.** That is the protocol's limit. One response holds a maximum of 100 items in its `values` array, ranked by relevance. To learn whether matches were left out, look at the optional `total` count and the optional `hasMore` flag when the server supplies them.